An impact assessment from the AI Governance plugin (`ai-governance-legal`, in Anthropic's claude-for-legal repository) follows a baseline structure when the team gave the plugin no example to learn from at setup. The fix is to run setup again, with `/ai-governance-legal:cold-start-interview`, and supply a reference. Assessments get their format from that reference document, which the plugin's README calls the seed assessment.